The general HTTP errors of the Claude API can be returned by any method, and List Slack Workspaces is no exception. That beta Claude Tag method, `GET /v1/organizations/claude_tag/slack_workspaces`, has four specific error codes, each with status 403: `api_key_scope_missing`, `claude_tag_writes_not_enabled`, `compliance_configuration_restricted` and `organization_level_scoped_api_key_required`. The general errors apply in addition to those four.